Someone working in Claude Science, Claude's collection of science plugins, has two ways to get a skill (instructions Claude loads for a task) into a chat. The first takes no action, because Claude can bring in a skill on its own when the task needs it. The second is for when you want to decide which skill applies: enter `/` in the message box and select the skill.